Conversation Starters, the 2-3 suggested talking points in the Sales/BD template of the S&P Global plugin's tear-sheet skill, must be clearly labeled as Claude's synthesis. The template states that this part of the tear sheet is not raw data from the tools. Claude builds the questions from the data presented earlier in the document, and the instruction about marking them as synthesis reads "Label it clearly."